**Q: "Instruction file not loaded (where it leads couldn't be worked out)". Meaning? Claude Code, interactive session.**

Claude Code couldn't determine where that memory file leads, so it didn't load the file's instructions. One example cause is a link loop: the file is a link that leads back to itself, either directly or through a chain of other links.

Look at the file named on the notice's `path:` line and check whether it is such a link. If it is, you have two fixes:

- Point the link at a file that exists.
- Put a regular file in its place.

After either change, start a new session so the file gets loaded.